The Claude Cookbook guide "Summarization with Claude" (August 2024) advises regularly evaluating and refining a summarization approach. Its improvement steps include analyzing results from Promptfoo, its evaluation tool, to find strengths and weaknesses; refining prompts to fix issues such as conciseness or completeness; experimenting with chunking strategies for long documents; and adding post-processing. It also suggests tuning `max_tokens`, noting that sampling parameters such as temperature are not supported on current Claude models.